Contract issues at Rafael's company go up through one set of lawyers, and employment issues go through another. As the department's administrator, he has to record who leads legal and who gets called next, and a single list of names would be wrong for half the team.

The Company Profile template shared by all Claude for Legal plugins ends with a part called "Key people":

```
**GC / Head of Legal:** [Name]
**Escalation chain:** [Name → Name → Name, or "set per plugin"]
```

Rafael enters the name of the general counsel (GC) or Head of Legal in the first field. The escalation chain is a sequence of named people joined by arrows. Since his company has no single chain that fits all its work, he can write "set per plugin" in that field instead of listing names.